**Q: I thought `origin` on a TypeScript Agent SDK result just echoes the `origin` I put on my message. Why is it sometimes different or missing?**

It isn't an echo. The `origin` field on `SDKResultMessage` is the `SDKMessageOrigin` that Claude Code itself assigned to the user message that triggered the result, so don't rely on it being a copy of what you sent.

When Claude Code assigned no origin, the field is left out. That happens, for example, on a turn you began with a message having neither `origin` nor `isSynthetic`, and on results that come before any user turn, such as startup errors. Use optional access, as in `message.origin?.kind`.